A plant controller receives a report built from CSV exports. Before trusting any figure, he wants to see which files fed it and what dates they span.

The Claude for Manufacturing artifact style guide requires a freshness banner for this, calling it "the one component that is not optional." Any page built on export-sourced data opens with it, before the numbers, per the plugin's `absent-is-not-zero.md`. It states each source of data, when it last refreshed and the window it covers, in a table headed "Sources":

```html
<div class="panel freshness">
  <h2>Sources</h2>
  <div class="table-scroll">
    <table>
      <thead><tr><th>Source</th><th>Last refreshed</th><th>Covers</th><th>Status</th></tr></thead>
      <tbody>
        <tr>
          <td>NetSuite</td>
          <td class="num">Sep 8 06:10</td>
          <td class="num">Aug 1 – Sep 8</td>
          <td><span class="status status--good">Live</span></td>
        </tr>
      </tbody>
    </table>
  </div>
</div>
```

The controller reads those four columns first, then the figures below.